**Q: I'm mapping Claude Enterprise roles into a table. Which columns does each role give me?**

Six fields. Every RBACRole object in the `data` array from the Claude API's List RBAC Roles endpoint (`GET /v1/organizations/rbac_roles`, Claude Enterprise organizations only) carries:

- `type`: the object type, always `"rbac_role"`
- `id`: the role's ID
- `created_at`: when the role was created
- `display_name`: the role's name
- `source`: an object saying whether the role is built-in or custom
- `updated_at`: when the role was last updated

Both `created_at` and `updated_at` are RFC 3339 datetime strings. Key your table on `id`, because Anthropic may change the `display_name` of a built-in role.